# Comparing the Tools of the Airtable Connector for Claude

The Airtable connector for Claude provides 12 tools, the named operations that it makes available in a Claude conversation. Eleven of them fall into two groups, those that find or read data and those that create or change it. The twelfth is `ping`.

| Finding and reading | Creating and changing |
|---|---|
| `list_bases` | `create_table` |
| `search_bases` | `create_field` |
| `list_tables_for_base` | `create_records_for_table` |
| `get_table_schema` | `update_table` |
| `list_records_for_table` | `update_field` |
| | `update_records_for_table` |

## How the two groups differ

The six tools that write are symmetrical. Tables, fields and records each have one `create` tool and one `update` tool, which gives three of each kind. The five reading tools use a wider set of verbs: three names begin with `list`, one with `search` and one with `get`. Bases are the direct object of two reading tools, `list_bases` and `search_bases`, and of none of the writing tools.

## How the groups relate to the stated uses

According to the connector's listing in the Claude marketplace, users can ask questions about their Airtable data, analyze it, and create and update records, all through conversation. Questions and analysis depend on reading data, which is the work of the left column. Creating and updating records corresponds by name to `create_records_for_table` and `update_records_for_table` in the right column. The listing also says that users can make quick updates to Airtable without leaving the chat.